Watching Claude Code until a long task ends is unnecessary if the desktop can announce that the work is done. An engineer might kick off a refactor, leave to do something else, and return when the alert appears. This notification is something the engineer configures, and the Claude Code mechanism to configure for it is a Stop hook.